# Who fixes it? Routing Claude Code configuration messages

Some Claude Code configuration messages are yours to clear, while others belong to an administrator or another developer. Managed settings are the policies your organization deploys.

**`Unable to read managed policy settings.` (not a timeout).** The machine's administrator owns this one. They repair the problem on the `Detail:` line so the deployed source can be read, or they remove it. Anyone else forwards the message to them.

**`Managed settings contain invalid entries, including PreToolUse/PermissionRequest hooks that are NOT loaded`.** Look at the source named on each line. When it says `parent managed settings`, the application that launched Claude Code passed the entry in, so report it to that application's developer. For any other managed source, its administrator fixes or removes each listed entry, and other users send them the block.

**`otelHeadersHelper failed`.** Start with `/status` for the failure detail. If the script is yours, make it exit 0 within 30 seconds and print a JSON object of string header values on stdout. If it arrives through managed settings, ask whoever maintains them.

**`headersHelper not run`.** You can resolve this yourself. Run `claude` in the folder the message names, accept the trust dialog, and repeat the `-p` or SDK command. Alternatively, set `hasTrustDialogAccepted` in `~/.claude.json` under the exact `projects` key printed. Trusting a parent folder doesn't count, and a `-p` or SDK session doesn't either. The home directory is a special case: trust accepted there lasts for the current session only, so move to a project directory you have trusted.